# Decision Guide: When inventory-planner Turns to the Owner

Three situations in the inventory-planner skill, part of Anthropic's small-business plugin, call for Claude to ask or inform the business owner instead of proceeding on the data alone.

**Does the stock count have an as-of date?**
If it has none, the skill tells Claude to ask when it was counted. Everything downstream is stock divided by velocity, the units sold per day, so a two-week-old count on a fast mover produces a stockout date that has already passed. When the count is from the 1st and today is the 15th, there are two acceptable courses: net out two weeks of sales, or ask for a fresh count on the fast movers. Claude is to say which one it took.

**Does the sales history include the month being planned?**
If it does not, no seasonal multiplier should be computed. A multiplier drawn from nine months looks exactly like one drawn from three years. It gets used to buy real stock, and nobody can tell later which kind it was. The skill's good example says so and asks the owner:

```
120 days of history — no June in there, so I cannot compute a season.
You know this better than the data does. Roughly how much heavier is June?
```

**Has the vendor substituted a part?**
If so, the change must not be accepted quietly. A different part number going onto a customer's equipment is the owner's call and sometimes a warranty question. The skill says it is never a shipping detail. Claude is told to report the swap, give the part numbers both ways, explain the effect on cover (how long stock lasts) if the owner rejects it, and then let the owner decide.